Leila, a student, keeps her coursework many folders deep on a Windows laptop. Her video chat project, a React Native app on the Zoom Video SDK, will not build for Android, and the output keeps complaining about `build.ninja`.

The Zoom plugin's React Native Video SDK troubleshooting guide, in the GitHub repository anthropics/knowledge-work-plugins, describes this problem. According to the guide, Android native builds can fail on Windows when the project sits in a deep path. The symptom is CMake or Gradle failures in native modules, for example repeated `build.ninja` dirty/regeneration failures.

The fix is to move the project to a short path. The guide's example is:

```
C:\temp\rn-video-sdk-example
```

After the move, Leila should clean the Android artifacts and rebuild from the shorter path.